**Q: What does cma-dispatcher do if I never set a claim mode?**

`cma-dispatcher`, which gives each Claude Managed Agents session its own Kubernetes sandbox pod, defaults to `sandbox_claim` unless the `agents.x-k8s.io` API version is `v1alpha1`. In that mode it creates a SandboxClaim, which takes a Sandbox from the warm pool. The pod proves its identity with a projected service-account token, and the dispatcher verifies the token with a Kubernetes TokenReview. You can state the mode with the `-claim-mode` flag or with its variable:

```sh
CMA_DISPATCHER_CLAIM_MODE=sandbox_claim
```

Under `v1alpha1`, `sandbox_claim` is refused and the default becomes `direct`, where the dispatcher creates the Sandbox with no claim. With `-api-version auto`, you must set the claim mode yourself.